**What do I give up by deleting old reasoning blocks before restarting a message thread with a new system prompt?**

You lose the earlier reasoning: the model answers without it. In exchange you avoid a possible 400. A message thread is the beta Messages API feature that holds a conversation server-side, and changing its `system` or `tools` means sending the full conversation in a new create request (`"thread": {"type": "create"}`). On Claude Opus 5.6 and 5.5, Claude Sonnet 5.6 and 5.5, Claude Haiku 5.5, Claude Fable 5.2 and 5.1, and Claude Mythos 5.2 and 5.1, that change makes the existing reasoning blocks invalid. Strip both block types, `thinking` and `redacted_thinking`, from every message in the conversation that you send, not only from the most recent reply.